**`claude_code.session.count`**

`claude_code.session.count` is the Claude Code OpenTelemetry metric that increments at the start of each session. Besides the standard attributes, it has `start_type`, which records how the session began: `"fresh"`, `"resume"`, `"continue"`, or `"agents_view"`. The value `"agents_view"` identifies the `claude agents` dashboard process, a local UI that the user launches rather than a conversational session. Filtering on that value separates UI process launches from conversational sessions.